**Decision guide: should a pipeline delete this Plugin through the Claude API?**

Delete Plugin, `DELETE /v1/organizations/plugins/{plugin_id}`, is permanent. It removes the Plugin with all of its versions, exactly as an administrator's deletion in claude.ai would. These questions help before an automated cleanup calls it.

**Is the only reason that the pipeline does not recognize the Plugin?** Then do not delete it. Anthropic's documentation warns against deleting a Plugin only because your pipeline did not create it: a member or an administrator might have added it in claude.ai. Unfamiliar entries can appear in List Plugins (`GET /v1/organizations/plugins`), because that newest-first list covers members' personal plugin marketplaces as well as the organization's own.

**Does ownership block the deletion?** It does not. The endpoint deletes Plugins belonging to the organization or to a member, including a member who has since left the organization.

**Has a member-owned Plugin been shared with others?** List Plugin Shares shows the shares its owner has given, most recently granted first:

```
GET /v1/organizations/plugins/{plugin_id}/shares
```

Each share goes to every member of the organization, to an RBAC Group (a group of users in the Claude Enterprise tenant), or to a single member.

**What would be lost?** List Plugin Versions returns the versions newest first, and Get Plugin Version retrieves one by its ID or retrieves the newest:

```
GET /v1/organizations/plugins/{plugin_id}/versions
GET /v1/organizations/plugins/{plugin_id}/versions/{version}
```

Every version in that list is deleted together with the Plugin.